If skills or the Add option does not appear in Claude.ai while you are installing the Instrument Data to Allotrope skill, the next step depends on your plan. On Team or Enterprise, get in touch with your team admin. Otherwise, open Settings, use the search to find the relevant option, and confirm that it is turned on; the term to search for is "Code execution".